**How do I create a vault and tie it to my own user record?**

*Python SDK, Managed Agents. Need the call, and how to map it back to my database.*

A vault is the per-user container that holds an end user's credentials in Managed Agents. Create it through the beta namespace of the Python SDK:

```python
from anthropic import Anthropic

client = Anthropic()

vault = client.beta.vaults.create(
    display_name="Cookbook demo user",
    metadata={"internal_user_id": "u_demo_001", "team": "engineering"},
)
print(f"vault: {vault.id}")
```

The `display_name` is what shows up in the Console. The `metadata` dict is where you would typically put your internal user ID, as `internal_user_id` does here, so that the vault can be mapped back to a record in your own database. Keep `vault.id`, since credentials and sessions refer to the vault by that ID.